"Getting started with Claude for nonprofits" is a Claude Academy guide that covers three things. It explains how to access Claude's nonprofit pricing, how to connect to fundraising and donor management tools, and how to get a team started. The guide is one of the "Start here" items in Claude Academy's Claude for nonprofits collection, which is written for nonprofit staff and admins.